# Migration note: moving a TypeScript MCP client from a secret to a private key

A service that reaches a Model Context Protocol (MCP) server through the OAuth Client Credentials extension can prove its identity in two ways: with a client secret, or with a JWT assertion signed by its private key. JWT assertions are preferred when possible, since they are short-lived and do not require transmitting the signing key. The authorization server validates the signature with the client's registered public key.

The MCP SDKs have one provider for each format. In TypeScript the move is from `ClientCredentialsProvider` to `PrivateKeyJwtProvider`, both exported by `@modelcontextprotocol/client`. The matching move in Python is from `ClientCredentialsOAuthProvider` to `PrivateKeyJWTOAuthProvider`.

Before, with a placeholder secret:

```typescript
const provider = new ClientCredentialsProvider({
  clientId: "my-service",
  clientSecret: "s3cr3t",
  expectedIssuer: "https://auth.example.com",
});
```

After:

```typescript
const provider = new PrivateKeyJwtProvider({
  clientId: "my-service",
  privateKey: process.env.CLIENT_PRIVATE_KEY_PEM,
  algorithm: "RS256",
  expectedIssuer: "https://auth.example.com",
});
```

The `clientSecret` option goes away, and `privateKey` and `algorithm` take its place. Both providers take `clientId` and `expectedIssuer`, the latter naming the one authorization server allowed to receive the credentials.

The connection code is identical for the two providers, because either one reaches `StreamableHTTPClientTransport` through the `authProvider` option. `Client` and the transport class come from the same package:

```typescript
const transport = new StreamableHTTPClientTransport(
  new URL("https://mcp.example.com/mcp"),
  { authProvider: provider },
);

const client = new Client(
  { name: "my-service", version: "1.0.0" },
  { capabilities: {} },
);

await client.connect(transport);
const tools = await client.listTools();
await transport.close();
```

Running this sequence after the swap exercises the new credential from start to finish: the client connects over the transport, lists the server's tools, and closes the transport.